# Glossary for workers that wrap MCP servers

These terms apply to Claude Managed Agents self-hosted sandboxes (beta, header `managed-agents-2026-04-01`, on the Claude API and Claude Platform on AWS).

**Custom tool.** A tool your own code runs. The agent emits `agent.custom_tool_use` and waits for a matching `user.custom_tool_result`.

**Wrapped tool.** An MCP server's tool declared on the agent as a custom tool. The worker forwards each allowed call over its open MCP session and posts the response back.

**Error tool result.** The result the worker posts when the MCP server reports that a tool failed. The failure reaches the model in a form it can react to.

**MCP client timeout.** A limit that turns a hung call into an error result in place of a stalled call, making the failure quicker to arrive and easier to understand. In Python it is an argument to the MCP `ClientSession`:

```python
ClientSession(read, write, read_timeout_seconds=timedelta(seconds=60))
```

**Reserved prefix.** One of `mcp__` and `ant__`. A custom tool's `name` cannot start with either, even when the tool comes from an MCP server.

**Built-in tool name.** A name such as `bash` or `read` that belongs to a built-in agent tool. A custom tool cannot reuse it. Rename any server tool that uses a reserved prefix or a built-in name before declaring it.

**Untrusted input.** The status of a wrapped tool's name, description, and results once they enter the model's context. That text can influence what the agent does with its other tools, including `bash` on the worker host. Wrap a server only if you operate it or trust it.